**Troubleshooting: an MCP extension changed and my integration broke**

*Symptom.* Code written against a Model Context Protocol (MCP) extension no longer matches the extension's specification, and you saw no announcement.

*Check whether the extension is Experimental.* Under SEP-3392, the "Extension Lifecycle" proposal created on 2026-09-25, a specification at `specification/experimental/<name>` or in an `experimental-ext-<name>` repository may change in any way, at any time, without notice. Approval from an Extension Maintainer (a maintainer listed in the repository's `MAINTAINERS.md`) is all it takes. If your extension is at this stage, the break is permitted, and the design may change again or vanish.

*If you need predictable changes, look for Stable.* SEP-3392 tied changes in Stable extensions to the release of new core protocol revisions. The reasoning was that every MCP request declares a protocol revision, and SEP-2663 already defines extension behavior per revision, so a natural change point existed. The earlier rules in SEP-2133 had no such point: official extensions could change at any time, with each breaking change requiring a new identifier.

*Don't blame SEP-3392 for a negotiation difference.* It updated the lifecycle from SEP-2133 but made no change to how extensions are negotiated.

*Confirm the rules against the right text.* SEP-3392, a Process-type proposal by Peter Alexander (PR #3392), is Final. It is kept as a record of the design as accepted and does not reflect later protocol changes. When its wording and current behavior seem to disagree, the current MCP specification and its changelog are authoritative.